Running a computer use task means repeatedly sending Claude the result of each desktop action and receiving the next request, stopping once a reply contains no tool call. Developers on Anthropic's Python or TypeScript SDK don't need to write that loop themselves. They subclass the beta computer toolset (Python requires SDK 1.12.0 or later), supply the prompt, and put an instance of the subclass in `tools`. The SDK helper that then drives the repetition is Tool Runner.